**Q: Our dashboard tracks `claude_code.pull_request.count`. Claude opens our pull requests through an MCP server, not the shell, so those are never counted, correct?**

That was true of earlier versions, but Claude Code 2.1.129 (May 6, 2026) widened the metric. From that release, the `claude_code.pull_request.count` OpenTelemetry metric counted pull requests and merge requests created via MCP tools, not just those created by shell commands. Keep the version in mind when you read a long time series: data from before 2.1.129 covers shell-created PRs and MRs only, so a rise after an upgrade may reflect the broader counting.